Property names, `enum` values, `const` values, and `pattern` regular expressions are the parts of a JSON schema that must stay free of protected health information (PHI) when the schema is used with Claude API structured outputs or with a tool set to `strict: true`. The API compiles such schemas into grammars and caches them apart from message content. Those cached schemas don't get the same PHI protections as prompts and Claude's responses.